The effort-switch probe was a raw-API test on a current top-tier Claude model that compared two kinds of conversation turn. When the top-level effort was switched mid-conversation, the full prefix was re-billed on 3 of 3 switches. When the conversation continued at the same effort, the full prefix was re-billed on none of 9 continuations. The result supports re-checking cache health after any effort change.